**Same model, same token counts, so the same price every time? A coworker says Claude billing has exceptions.**

Your coworker is right, and two cases change which rates apply.

The first is fast mode. When a response's `usage.speed` is `"fast"`, price it at fast mode rates. Fast mode is requested with `speed: "fast"` on Claude Fable 5.2 or Claude Opus 5.5, and it costs twice the standard token prices.

The second is Claude Haiku 5.5, which falls under long context pricing. Each request is priced at the rates for its own prompt length, so choose the rates request by request. Cache reads and cache writes count toward that length, which means uncached input alone is the wrong number to check.